**Which Bedrock credential wins when two are configured**

Consider a Claude Desktop on 3P configuration for Amazon Bedrock that contains both a named profile and a bearer token. The named profile is used, because the app picks whichever credential comes earliest in a fixed sequence. Identity provider sign-in ranks first, followed by in-app AWS sign-in, the named profile, the credential helper and, last, the bearer token. An administrator who wants the choice to be unambiguous sets `inferenceCredentialKind` explicitly.